**Does the `AnthropicFullAccess` policy let me switch on the Compliance API, and is that the same permission used to read the feed? This is Claude Platform on AWS.**

Yes to the first part, no to the second. `AnthropicFullAccess` includes `aws-external-anthropic:UpdateComplianceSettings`, the action an IAM principal needs on `Resource: "*"` to turn the Compliance API on.

Reading is governed by a different action. To fetch the Compliance API Activity Feed, where Access Transparency records views of your data by Anthropic staff as `anthropic_access` events, the principal needs `aws-external-anthropic:ListComplianceActivities`.

| Task | IAM action |
| --- | --- |
| Turn the Compliance API on | `aws-external-anthropic:UpdateComplianceSettings` on `Resource: "*"` |
| Read the Activity Feed | `aws-external-anthropic:ListComplianceActivities` |